Two machines on this morning's floor map are grey, and a production analyst needs to know whether they pulled the plant average down.

In Claude for Manufacturing, the `daily-production-report` skill applies the rule "absent is not zero" to its floor schematic. A confirmed machine with no output or downtime row reads *no data* in neutral grey. It is excluded from every average, named in the list under the schematic and never shown as 0% OEE (overall equipment effectiveness), so a meeting does not read a missing export row as a breakdown.

Grey has a second meaning, and the state word separates the two. A machine that has a row but no computable OEE, because output was recorded with no scrap or no ideal cycle time, reads *OEE N/A*. Its availability is still shown, and the reason is listed under the schematic.